To draft and publish content through a Telegram bot with Claude's help, a user first goes to tg.makebox.ai to set up the bot and a plan. The link between that bot and Claude comes from a Claude marketplace plugin built by MakeBox AI, whose listing describes its purpose as safe drafting and publishing. That plugin is named MakeBox Telegram Bot MCP.